The treasurer of a nonprofit receives a message saying that testing the Claude-powered grant-draft assistant "will be around $80." She asks where the figure came from, and the developer can't reconstruct it.

An eval cost estimate should show its formula so that the assumptions can be inspected. It starts from the pilot, a small trial of M cases. The pilot's median input and output tokens, with their range, at the model's prices per million tokens ($/MTok) give a cost per case C. The full run multiplies C by N cases and R reps (repeat runs of each case):

```
Pilot: M cases, median ~Xin / ~Xout tokens (range Xlo-Xhi).
At <model> prices ($A/MTok in, $B/MTok out): ~ $C/case (range $Clo-$Chi).
Full run = N cases × R reps × $C ~ $Y (range $Ylo-$Yhi), ~Z minutes.
```

The total carries a low-to-high range and an expected duration in minutes.